A birdwatching app's agent was refused when it tried to look something up online. The developer wants to know which rule blocked it, but the event gives a refusal and names no rule at all. He suspects a truncated payload.

The payload is complete. His Claude Managed Agents toolset has `web_search` switched off:

```json
{ "name": "web_search", "enabled": false }
```

When an agent names a tool that isn't enabled in the session, the server denies the call without evaluating any permission policy. The event therefore carries `evaluated_permission: "deny"` and has no `evaluation` object, which is the part that normally names the policy behind an outcome.

Changing the permission policy won't help, since no policy was consulted. If the job needs search, he sets `enabled: true` on that `configs` entry, with `allowed_domains` when the sites are known in advance. His handler should also accept a denial that lacks `evaluation`.